Kenji's podcast-editing platform offers free show-note previews that his company pays for, and full transcript summaries that each studio should pay for. Studios have already connected their Claude Console organizations, and he needs to tell Anthropic who pays for which call.

Linked billing (beta) settles this on each request to `/v1/messages` or `/v1/chat/completions`. For a summary, which is customer-paid, Kenji sends three things: the studio's user profile ID (the profile he created for that customer organization), the billing beta header, and `billing_policy` with `bill_to` set to `user_profile`. The exact header values are in the Claude Platform Docs. For a free preview, he sends the request without `billing_policy`, and his own organization pays. The profile ID has to be the one used to start that studio's link.